The Claude Code self-hosted runner, the program that executes cloud sessions on your hosts, clones from and pushes to your git host over HTTPS or SSH. It authenticates with credentials that your deployment provides, and per-session minted credentials are one of the options. The Anthropic git proxy changes the route: with it, git traffic for repositories on github.com goes through `api.anthropic.com` instead. Self-hosted environments are in public beta on Team and Enterprise plans and are off by default.